The Zapier connector for Claude provides five tools whose names refer to Zapier actions. Its marketplace listing gives the tools by name:

```
discover_zapier_actions
inspect_zapier_actions
enable_zapier_action
execute_zapier_read_action
execute_zapier_write_action
```

Execution is split across two tools, one named for read actions and one named for write actions. The other three names begin with the verbs discover, inspect and enable.